A long `switch` statement sits at the center of a school-enrollment helper. It maps every browser action that Claude requests to a function and assembles each reply by hand, and the reply format keeps drifting.

With the browser toolset in the Anthropic Python and TypeScript SDKs (beta), one method replaces that dispatch. The toolset's driver, a subclass of `BetaAbstractBrowserToolset20260801`, is held in `browser`, and `call` is a `tool_use` block from Claude's response. In a loop written without the SDK's tool runner, TypeScript awaits the answer:

```typescript
const result = await browser.toolResult(call);
results.push(result);
```

Python uses `result = browser.tool_result(call)`. The SDK builds the `tool_result` block from what the driver returns, and the collected blocks go back to Claude as the content of the next `user` message.

Neither method catches `ToolsetUsageError`, so it reaches the caller. After a failed call, the turn's later calls are answered without being run.